**A variable that switches off the provider's Auto mode review**

During a test of Auto mode checks through an LLM gateway, a Claude Desktop session may never ask the model provider to review Claude's actions because a variable has turned that review off. The variable is `CLAUDE_CODE_AUTO_MODE_SERVER`, and it should be taken off the device used for testing. Among the diagnostic report's `cli_api_auto_mode_server_check` lines, this cause appears as `not_requested` with one of two reasons, `user_switch_off` or `third_party_switch_off`.